`console.url` has no default on a self-hosted Claude Managed Agents server, so the alert emails that risk detection sends stay without a link until an operator sets it. Its environment variable is `CMA_CONSOLE__URL`. The value is the address that people use to open the console on that server. It has to be an `https` address with no path, and the one exception is that plain `http` works when the host is `localhost` or a loopback address.

```yaml
console:
  url: https://cma.example.com
```